# Built-in tool calls in a Managed Agents event stream

A Claude Managed Agents session records its activity as events, which the beta List Events endpoint of the Claude API returns from `GET /v1/sessions/{session_id}/events`. A call to a built-in agent tool appears as two event types: one for the invocation and one for the outcome.

**The invocation.** When the agent invokes a built-in agent tool, the session emits `agent.tool_use`. Every such event has an `id`, the tool's `name`, an `input` map and a `processed_at` timestamp. Three more fields are optional: `evaluated_permission`, `evaluation` and `session_thread_id`.

**The outcome.** An `agent.tool_result` event represents the result of executing the tool. Its `tool_use_id` field holds the `id` of the `agent.tool_use` event that it answers, so that value is the key for pairing the two. The result may include a `content` array, whose items can be text, image, document or search result blocks, and it may include `is_error`, a boolean that can also be null. Both fields are optional, and the same two appear on `agent.mcp_tool_result`, the result event for tools that an MCP server provides.

**Calls that come from a subagent.** On a thread's own events, `session_thread_id` is empty. A value in that field means the `agent.tool_use` event was cross-posted from a subagent's thread so that its permission request shows up on the primary thread's stream. The field is there for information only. The server routes the matching `user.tool_confirmation` or `user.tool_result` by `tool_use_id`, and clients do not send `session_thread_id` back.